**Q: Our team pins approved messaging in #marketing. I believe the Brand Voice plugin's Slack discovery checks pins, doesn't it?**

It does. The Slack search strategy in the discover-brand skill of Tribe AI's Brand Voice plugin includes a step for checking pinned messages in two channels, #brand and #marketing. The stated reason is that pinned items often contain approved brand resources or decisions, so a pin in your #marketing channel is in one of the places the skill is told to look. Checking pins is one of three Slack approaches, together with channel search and message search for terms such as "brand guidelines".